**Resuming turns and resume middleware in the Ruby SDK**

A thread turn could be resumed from its token once release 2.25.0 of the Anthropic Ruby SDK came out on 2026-12-22. Developers looking for the middleware tied to resuming will find it under the name `BetaAutoResumeMiddleware`, introduced in that version too. Both additions accompanied the `resumption-2026-10-08` beta, which lets a caller continue a Claude response after it stopped at a limit.